**`/doctor` and `claude doctor` in Claude Code 2.1.153**

`/doctor` and `claude doctor` both took on update-related roles in Claude Code 2.1.153. The release added a one-time notice that appears when an npm global install of Claude Code can't auto-update, and `/doctor` lists the fixes for that situation. `claude doctor` began showing the result of the last update attempt.